# Reference comparison: the three sub-fields of `inference_data_privacy`

In the Claude API's beta Create Workspace endpoint (`POST /v1/organizations/workspaces`), `inference_data_privacy` controls where a Workspace's retained inference data and transcript copies go, and whether Anthropic's human review applies. A request that uses it must carry `efs-2026-10-01` in the `anthropic-beta` header. The object and its three sub-fields may be omitted, but none of them may be null.

| Sub-field | What it governs | `type` values | When omitted |
|---|---|---|---|
| `human_review` | Whether Anthropic's human review applies | `enabled`, `disabled` | `enabled` |
| `safeguards_storage` | Data retained by Anthropic's safeguards systems | `internal`, `external`, `none` | `internal`, or `none` with zero data retention |
| `transcripts_storage` | Copies of transcripts and cases | `internal`, `external` | `internal` |

**`human_review`.** The value `disabled` is not a free choice; it needs Anthropic's approval.

**`transcripts_storage`.** Cases are Anthropic's safety findings about the Workspace's transcripts. With `external`, copies of transcripts and cases go to the External Storage that `external_storage_id` names, once the attach takes effect. With `internal` there is no External Storage, so no copies are made.

**`safeguards_storage`.** For organizations with zero data retention, this field also acts as the retention switch. Changing to `external` turns retention on, and `none` turns it off while detaching the field's External Storage. These organizations must use the Console to change it to `internal`.

For an organization without zero data retention, omitting the object has the same result as these explicit values:

```json
{
  "name": "Prototypes",
  "inference_data_privacy": {
    "human_review": { "type": "enabled" },
    "safeguards_storage": { "type": "internal" },
    "transcripts_storage": { "type": "internal" }
  }
}
```